To cap what a Claude Team organization pays once members exceed their seat allowance, an owner can set an organization-wide spend limit in Organization settings > Usage, and some organizations can set limits per member too. The cap matters in the unified chat and Cowork experience because code and file tasks can draw down a seat's allowance more than a brief chat does. Extra work is charged at standard rates until the limit is reached, and this billing applies when the organization has enabled usage credits.